**Q: We launch soon and I want numbers I can look at early. What does the write-spec skill suggest tracking in the first stretch?**

Those are leading indicators, which the `write-spec` skill in Anthropic's product-management plugin defines as metrics that change quickly after launch, within days to weeks. It lists six. Adoption rate is the percentage of eligible users who try the feature, and activation rate is the percentage of users who complete the core action. Task completion rate is the percentage who successfully accomplish their goal. Time to complete measures how long the core workflow takes. Error rate captures how often users encounter errors or dead ends, and feature usage frequency is how often users return to use the feature.